# Review comments on a team runbook for Claude Tag

A teammate drafted notes on making Claude Tag (Claude in Slack) mention-only in a channel. The notes concern **How Claude participates**, the per-channel setting that controls when Claude replies to messages.

> Draft: Send this to stop unprompted replies to your own messages.
>
> `@Claude only respond in this channel when someone @-mentions you directly.`

**Comment:** The wording works, but the scope is wrong. It sets the channel to **Only when @-mentioned** for everyone, not just the sender. Claude confirms the change.

> Draft: After that, Claude is quiet in all existing threads.

**Comment:** Threads Claude already joined keep forwarding replies. Each one has to be quieted from inside the thread.

> Draft: Slack is the only place to change this.

**Comment:** Add two more places: the channel's Configure page, and Claude Tag admin settings (https://claude.ai/admin-settings/claude-tag), where an Owner or a Claude Tag admin can change it. Also cover the locked case. If Claude declines because an Owner or a Claude Tag admin locked the channel's settings, ask one of them to make the change in admin settings.

> Draft: To restore unprompted replies, mention Claude once.

**Comment:** Answering a mention doesn't alter the setting. If unprompted replies don't return and the Configure page shows **Only when @-mentioned**, switch it to **Respond automatically**.

> Draft: (no verification step)

**Comment:** Please add one. The channel's current option appears under **How Claude participates** on its Configure page. For an instruction Claude saved, ask in the channel:

```text
@Claude what do you remember about responding in this channel?
```